**`prompt_inputs_spec` in the meal plan example**

`prompt_inputs_spec` is the `generate_dataset` argument that maps each input name to a description of that input. In the meal plan example from Claude Academy's "Claude with Amazon Bedrock" course, it names four inputs, with height in cm and weight in kg. Here `evaluator` is an instance of the course's Python `PromptEvaluator` class, and the call asks for three test cases:

```python
dataset = evaluator.generate_dataset(
    task_description="Write a compact, concise 1 day meal plan for a single athlete",
    prompt_inputs_spec={
        "height": "Athlete's height in cm",
        "weight": "Athlete's weight in kg",
        "goal": "Goal of the athlete",
        "restrictions": "Dietary restrictions of the athlete"
    },
    num_cases=3
)
```